**Set `limit=50` on the Claude API analytics cost endpoint, got more than 50 rows back. Bug?**

Probably not; check your `group_by[]`. On the beta endpoint `GET /v1/organizations/analytics/cost`, `limit` is the number of rows per page, from 1 to 1000, with a default of 20. Grouping on `cost_type` or `token_type` fans each row out into several, one per cost component or per token type, and those fan-out rows aren't counted toward `limit`. The `data` array can therefore be longer than `limit`, so don't size buffers or write assertions on the assumption that it's a hard cap.

Requests must carry `analytics-usage-cost-2026-08-24` in the `anthropic-beta` header and use an Admin API key or one with the `read:analytics` scope. Organizations with HIPAA readiness enabled can't use the endpoint.